**How to start a brand-new Claude skill**

A skill built from nothing needs a template directory first, and one command produces it, given the skill's name and an output directory:

```bash
scripts/init_skill.py <skill-name> --path <output-directory>
```

Only a skill that already exists, and that needs iteration or packaging, may bypass this. For any new skill the instruction is to run the script always. The rule comes from Step 3 of the skill-creator skill in Anthropic's `anthropics/financial-services` repository, which describes `init_skill.py` as making creation more efficient and reliable.